**What answers at `http://hello-mcp:9000`?**

The example proxy config for MCP tunnels on Claude Platform (research preview) contains this route, which you may swap out or keep beside your own:

```yaml
routes:
  echo: http://hello-mcp:9000
```

Its target is a container that works in `/app`, mounts `./hello_server.py:/app/hello_server.py:ro` and runs `sh -c "pip install --quiet mcp && python hello_server.py"` to start the Python sample MCP server. In both the programmatic and manual Docker Compose paths, you add it by appending a service with `cat >> docker-compose.yaml`, under the name `hello-mcp`.